**Headless runs in Claude Code**

Headless runs of Claude Code are verified by two outputs: their JSON result and their exit code. This check is one part of verifying unsupervised work, where the review should be as serious as the run was unwatched. It sits alongside reading the diff yourself, turning the tests into a hook that gates the turn, and getting a cold second opinion from a fresh session or sub-agent on anything that matters.